Python developers looking for a separate Anthropic package for Claude in Microsoft Foundry do not need one. Anthropic's client SDKs add Foundry support through a platform-specific package or client class, and in Python that support arrives with the main SDK. An extra library comes in only for Microsoft Entra ID authentication, through `pip install azure-identity`. The command that installs or upgrades the SDK itself names the `anthropic` package:

```bash
pip install -U "anthropic"
```